**Claude's multiple-choice questions in Claude Code**

The multiple-choice questions that Claude asks in Claude Code were revised in version 2.1.339 (December 7, 2026). An improvement let you type on any option to answer in your own words, with Esc moving what you typed to the prompt. Two elements were removed from Claude's questions in the terminal: option previews and the "Chat about this" row.